**Can the Kobiton plugin steer a device toward a goal I describe in plain words, and does it grab a device for me first?**

It can steer a device, but the skill for this expects the device to be reserved already. In the Claude marketplace's Testing plugin for the Kobiton mobile testing platform, `drive-automation-session` drives "an already-reserved Kobiton device from a natural-language intent," meaning a goal stated in ordinary language.

To do so, the skill opens an automation Appium session directly against the Kobiton WebDriver hub. It then works in an observe-decide-act loop, repeatedly observing, choosing what to do next and acting on the device. The starting condition is the reservation: the skill's description assumes the Kobiton device has been reserved before the session begins.